The raw video capture guide for the Zoom Windows Meeting SDK, included in the partner-built Zoom plugin, lists four ways to choose whose video to capture. For all participants, the app loops through the participant list and subscribes to each one. For the active speaker, it calls `GetActiveVideoUserID()`. For itself, it takes the ID of its own user. For a specific name, it loops over participants and matches `GetUserName()`. The guide writes the active-speaker and self lookups like this:

```cpp
IMeetingVideoController()->GetActiveVideoUserID()
IMeetingParticipantsController()->GetMySelfUser()->GetUserID()
```